**Design note: hosting and HTTP access in the C# MCP weather server**

The Model Context Protocol (MCP) quickstart server for C# is a console application that uses standard I/O (STDIO) transport and fetches data from the National Weather Service API. Its whole `Program.cs` is short:

```csharp
using Microsoft.Extensions.DependencyInjection;
using Microsoft.Extensions.Hosting;
using ModelContextProtocol;
using System.Net.Http.Headers;

var builder = Host.CreateEmptyApplicationBuilder(settings: null);

builder.Services.AddMcpServer()
    .WithStdioServerTransport()
    .WithToolsFromAssembly();

builder.Services.AddSingleton(_ =>
{
    var client = new HttpClient() { BaseAddress = new Uri("https://api.weather.gov") };
    client.DefaultRequestHeaders.UserAgent.Add(new ProductInfoHeaderValue("weather-tool", "1.0"));
    return client;
});

var app = builder.Build();

await app.RunAsync();
```

*Builder.* `CreateEmptyApplicationBuilder` is used in place of `CreateDefaultBuilder` so that no additional messages reach the console. Only servers on the STDIO transport need this precaution.

*Server registration.* One chain sets up MCP: `AddMcpServer()`, then `WithStdioServerTransport()`, then `WithToolsFromAssembly()`. `builder.Build()` produces the app and `app.RunAsync()` runs it.

*HTTP client.* `AddSingleton` registers an `HttpClient` whose base address is `https://api.weather.gov` and whose User-Agent identifies the product `weather-tool`, version `1.0`. The tool methods, which are the functions that the LLM can call with user approval, declare `HttpClient client` as a parameter.

*JSON handling.* An extension class keeps the request and parsing code in one place:

```csharp
using System.Text.Json;

internal static class HttpClientExt
{
    public static async Task<JsonDocument> ReadJsonDocumentAsync(this HttpClient client, string requestUri)
    {
        using var response = await client.GetAsync(requestUri);
        response.EnsureSuccessStatusCode();
        return await JsonDocument.ParseAsync(await response.Content.ReadAsStreamAsync());
    }
}
```

A tool passes a `requestUri` and receives a parsed `JsonDocument`. The call to `EnsureSuccessStatusCode()` sits between `GetAsync` and `JsonDocument.ParseAsync`, so the status is checked before the content stream is parsed.